**Claude app on my phone: which icon starts a spoken conversation? I see a microphone and something else.**

Tap the other one. The voice mode icon is the sound wave symbol that sits next to the microphone icon in the text input field. On both iOS and Android, the sequence is:

1. Open the Claude app.
2. Tap the sound wave symbol in the text input field.
3. Pick a voice.
4. Start speaking, which begins the conversation.

Voice mode lets you talk to Claude and hear its replies. It is a beta feature on all plans, from Free through Enterprise, and it is built to work best from a phone.